**Q: Our review tool edits memories while agent sessions share the same store with write access. How do I stop the tool from clobbering something an agent just wrote?**

Use optimistic concurrency, meaning the write is conditional on the memory being unchanged since you read it. Claude Managed Agents memory stores (beta) support this through a `content_sha256` precondition on update. Pass the content hash from the memory object you read, as in this Python SDK call:

```python
client.beta.memory_stores.memories.update(
    memory_id=mem.id,
    memory_store_id=store.id,
    content="CORRECTED: Always use 2-space indentation.",
    precondition={"type": "content_sha256", "content_sha256": mem.content_sha256},
)
```

The `precondition` object carries the type `content_sha256` and the hash value itself. Your edit goes through only while the stored content still has that hash, which protects a concurrent write from being overwritten.